A robotics lab runs an experiment-logging agent on self-hosted Claude Managed Agents, release 0.17.0. Its internal sign-in service was set up quickly over plain HTTP, and it has worked so far. In a trial upgrade, the new server never comes up.

The cause is the `issuer_url` setting, which holds the address of the identity provider that issues callers' tokens. In upgrades from 0.17.0 or earlier, an `issuer_url` that starts with `http://` stops the new release from starting. The lab has to serve its identity provider over HTTPS, switch the running release's `issuer_url` together with the provider's `iss` claim, and put the same URL in the new release's settings. One provider is excused from the rule: the mock sign-in provider from the quickstart can keep an `http://` address.